A team that runs one streaming agent on several clouds can get unbuffered tool input, meaning tool arguments that arrive while Claude writes them, on each of these: Microsoft Foundry, Vertex AI, Amazon Bedrock, Claude Models on Google Cloud (Anthropic managed), Claude Platform on AWS and the Claude API. Every model is covered. Older Bedrock deployments of Haiku 4.5, Sonnet 4.0, Sonnet 4.5, Opus 4.5 and Opus 4.6 need care, since they have answered with a 400; when that happens, the tool should be sent to them without the setting. That setting is the tool field `eager_input_streaming`.

```json
"eager_input_streaming": true
```